A backend developer at a publishing company is writing code that reads back what has been attached to a project. Before he defines his data model, he wants to know whether an attachment always has one shape or whether his parser has to expect more than one.

It has to expect two. In Anthropic's Compliance API, the List project attachments endpoint, `GET /v1/compliance/apps/projects/{project_id}/attachments`, lists the files and documents attached to a project, and its response type is defined as a choice between two types:

```
AttachmentListResponse = ProjectFile or ProjectDoc
```

An `AttachmentListResponse` is therefore either a `ProjectFile` or a `ProjectDoc`. The two alternatives match the two things that the endpoint lists, files and documents. The developer models the type as a union and gives his parser one branch for `ProjectFile` and another for `ProjectDoc`.